**Rotating vault credentials in Claude Managed Agents**

Rotation of a Claude Managed Agents vault credential can change the secret value and the `display_name`, and on environment-variable credentials it can also change `injection_location`. Structural fields are locked. Credentials are re-resolved periodically, so both rotation and archival propagate to sessions that are already running. OAuth refresh failures are diagnosed through `…/mcp_oauth_validate`, which reports `valid`, `invalid` or `unknown`. The related webhooks are `vault.archived/deleted` and `vault_credential.archived/deleted/refresh_failed`.